# Worked Example: A Context-Editing Request in C# and the Three Beta Namespaces

A tool-heavy agent written with the Anthropic C# SDK should clear old tool uses from its conversation. Context editing does that, and it is a beta feature, so the request goes through `client.Beta.Messages.*`.

That choice fixes the request type. The SDK defines `MessageCreateParams` twice, and the beta path takes the one in `Anthropic.Models.Beta.Messages`; the same-named class in `Anthropic.Models.Messages` is for `client.Messages.*`.

```csharp
using Anthropic.Models.Beta.Messages;

var parameters = new MessageCreateParams
{
    // other request fields omitted
    Betas = ["context-management-2025-06-27"],
    ContextManagement = new BetaContextManagementConfig
    {
        Edits = [new BetaClearToolUses20250919Edit
        {
            Trigger = new BetaInputTokensTrigger(30000),
            Keep = new BetaToolUsesKeep(3),
            ClearAtLeast = new BetaInputTokensClearAtLeast(5000)
        }]
    }
};
```

`Trigger`, `Keep` and `ClearAtLeast` are optional. The beta value `compact-2026-01-12` would be wrong here, because it goes with `BetaCompact20260112Edit`.

One import covers the snippet, since the context-editing configs live in `Anthropic.Models.Beta.Messages`. The compaction configs, `BetaMessage` and `BetaRequestMcpServerUrlDefinition` are in that namespace too, so using them later adds no new `using` line.

Two neighbors with similar names hold other things. `Anthropic.Models.Beta` contains the shared beta constants, not the request and response types. `Anthropic.Helpers.Beta` contains beta helper utilities. The helper namespace matters once the team wants the tool execution loop to run without hand-written code: tool use goes through the Messages API, and the beta class `BetaToolRunner` automates the loop.

```csharp
using Anthropic.Helpers.Beta; // BetaToolRunner
```